Workiom is a plugin listed in the Claude marketplace, at claude.com/marketplace/plugins/workiom. Its purpose is to build and publish Workiom vibe apps. A vibe app is a self-contained page that runs inside a Workiom workspace. It reads and writes that workspace's lists, and it does so using the session of whoever is viewing the page.